`ZOOM_REDIRECT_URI` is the `.env` key that holds the callback URL for installs and auth in a Zoom Team Chat app. The Team Chat environment variable reference of the partner-built Zoom plugin, in Anthropic's knowledge-work-plugins repository, ties its requirement to one condition: the key is needed for the OAuth code flow. Its value is found in Zoom Marketplace, in the OAuth redirect/allow list.

```
ZOOM_REDIRECT_URI
```